**Which operating system does Claude's computer use desktop run, and does it start empty?**

*I pictured a blank machine where Claude would have to install a spreadsheet program before doing anything useful.*

The environment Anthropic describes for the computer use tool runs on Linux and comes with software already in place. Its desktop is a lightweight UI made of Mutter, the window manager, and Tint2, the panel. Together they give Claude a consistent graphical interface to work in. Preinstalled Linux applications include Firefox, LibreOffice, text editors and file managers, all available for Claude to use while completing tasks. In that setup, a job involving an office document or a web page can begin with programs that are already present. This desktop is part of the sandbox that your application runs.